"First-order" is the qualifier that limits the Claude API task-time equation (calls × time to first token + output tokens ÷ output speed + everything else). The equation sets the order in which to consider changes and does not deliver the verdict on them. Two effects it misses are a smaller model that finishes later and a prefetch that delays the first token. Both become visible only when the change is measured, so a move to a smaller Claude model comes with no guarantee of a faster task.